Three agents and two subagents in a self-hosted Claude Managed Agents deployment mean five users in the Keycloak realm, since none of them may share one. The operator supplies the ID and the scopes for each. When creating a user, the administrator leaves group membership empty and grants just the roles that match that agent's scopes. Keycloak attaches a `default-roles-` role automatically, and removing it isn't necessary. The role assignments are made on the user's **Role mapping** tab.